**Q: Our support bot tells Claude "you are ticket 14 in the queue" on every call. It feels like system prompt material. Any reason not to put it there?**

Yes. A queue position changes with each request, and anything that changes ahead of the stable prefix turns every Claude API request into a full cache write. Claude's prompt cache needs a byte-exact prefix match.

Put the queue position at the end of the newest user turn, after the last cache breakpoint (the marker that ends the cached content). Timestamps and status lines go in the same place. Anthropic tested this with a 25-token status line. At the front of the system prompt, it made each request write the whole conversation to the cache. At the end of the newest user turn, it left the cache read intact.